**Q: Strange mismatch: a conversation with edited history gets a 400 from Claude Sonnet 5.6 as a direct call, but raises nothing when submitted in a batch. Which result do I trust?**

Trust the direct call. The 400 comes from the prefix check: when you send a thinking block back to Claude Sonnet 5.6, the API verifies that the system prompt, tools and earlier messages before it haven't changed. A regular Messages API request that fails gets a "bound to a different conversation" 400 error by default.

Batches behave differently. A batch item that fails the same check returns no error by default, and the API can drop its failing thinking blocks. A clean batch therefore doesn't show that your history is unedited. Run this test on Claude Sonnet 5.6 outside a batch.